Two lines vanish in a tidy-up commit at a landscaping software vendor: one turned Claude off in the announcements channel, and one kept it silent while Slack guests were in a partner channel. The author assumes that deleting lines is harmless.

In a Claude Tag sync from version control, undeclared settings get cleared, meaning set to `null` so that the channel inherits them again. That can widen where Claude answers, in two ways:

- Clearing a stored `false`, such as `enabled`, can turn Claude on.
- Clearing a guest policy of `restrict`, under which Claude doesn't answer while a guest is present, can let it answer with a Slack guest in the channel.

Check for both before syncing through the Claude Tag API (beta, Claude Enterprise organizations only). If the vendor wants the old behavior, the lines go back into the configuration so that the sync doesn't clear them.